**The advisor tool: two models in one request**

The advisor tool on the Claude API divides a task between two models. The *executor* is a faster, lower-cost model that does the work and writes the response. The *advisor* is a higher-intelligence model that the executor can consult in the middle of generating. On each consultation the advisor reads the conversation and produces a plan or a course correction, after which the executor carries on with the task.

This division suits long-horizon agentic workloads such as coding agents, computer use and multistep research pipelines. In that kind of work most turns are mechanical, yet an excellent plan is crucial. Because the executor generates the bulk of the tokens at its own rates, the arrangement reaches close to the quality of the advisor working alone without paying advisor rates for most of the output.

A consultation happens on Anthropic's servers. Anthropic runs the advisor model in a separate inference pass and hands it the executor's transcript as quoted context. The advisor's response goes back to the executor as an `advisor_tool_result` block, and the executor resumes generating with the advice available to it.

From the application's side, the whole exchange fits inside a single `/v1/messages` request and needs no extra round trips. One exception exists: a turn can pause mid-call, and the application resumes such a turn with a follow-up request.

The tool is in beta, and requests must carry the beta header `advisor-tool-2026-03-01`.